In the Claude marketplace, a Verified developer tier tells users that Anthropic has verified the identity of the developer behind a plugin. PaidSync carries that tier on a plugin that appears in both the Marketing category and the APIs category. The plugin deals with Google Tag Manager containers, and its listed name is Google Tag Manager Skills by PaidSync.ai.